**What format does `organization_id` take when downloading a plugin archive, and why would I get a 400 versus a 404?**

On Download Plugin Version Archive in Anthropic's Plugins API (Claude Enterprise only), `organization_id` is an optional query parameter. It lets a `read:org_audit` or `read:compliance_org_data` key created for all of a parent organization's linked organizations read a child organization. Give it either the organization's UUID or its `org_`-prefixed ID. A value in neither form returns a 400. A 404 has different causes: the organization you named is not a child of the key's parent, or the Plugins API is not available in that organization.